A utilities company adds an `https://` route from its MCP tunnel to the identity provider so that Claude Enterprise members can sign in to a meter-readings MCP server. The identity provider's certificate was issued by the company's own certificate authority (CA), and the engineer needs the tunnel's proxy to trust it.

The setting depends on which CA is involved:

* **A public CA, or one added to the proxy's image:** set `upstream.tls.include_system_cas` to `true`.
* **Any other private CA:** set `upstream.tls.ca_file` to a bundle that holds this CA, mounted in the proxy's container. Keep any CA that is already in the bundle.

The company's CA isn't in the image, so the second case applies. The change goes under `gateway.config` in the chart values, or in `config/mcp-proxy.yaml` on Docker Compose, with each dot read as a nested key.